**How to run two tools with the Python tool runner**

The tool runner, a beta feature of the Anthropic Python SDK, runs your functions when Claude calls them and manages the conversation for you. These steps set it up with `claude-opus-5-6` and the synchronous client.

1. Import `Anthropic` and `beta_tool` from `anthropic`.
2. Write each tool as a function with type hints and a docstring, describing the parameters under `Args:`. Decorate it with `@beta_tool`. You write no JSON schema yourself, because the decorator derives one from the arguments and the docstring.
3. Turn structured results into strings. A dictionary goes through `json.dumps`, and a number goes through `str`.
4. Pass the decorated functions directly in `tools` to `client.beta.messages.tool_runner`, then loop over the runner to receive each message.

```python
import json
from anthropic import Anthropic, beta_tool

client = Anthropic()


@beta_tool
def get_weather(location: str, unit: str = "fahrenheit") -> str:
    """Get the current weather in a given location.

    Args:
        location: The city and state, e.g. San Francisco, CA
        unit: Temperature unit, either 'celsius' or 'fahrenheit'
    """
    return json.dumps({"temperature": "20°C", "condition": "Sunny"})


@beta_tool
def calculate_sum(a: int, b: int) -> str:
    """Add two numbers together.

    Args:
        a: First number
        b: Second number
    """
    return str(a + b)


runner = client.beta.messages.tool_runner(
    model="claude-opus-5-6",
    max_tokens=1024,
    tools=[get_weather, calculate_sum],
    messages=[
        {
            "role": "user",
            "content": "What's the weather like in Paris? Also, what's 15 + 27?",
        }
    ],
)
for message in runner:
    print(message)
```

An application built on the async client needs two changes to each tool definition: the decorator becomes `@beta_async_tool`, and the function is declared with `async def`.